"Forum-Derived Top Questions (REST API)" is a troubleshooting file in the rest-api skill of the partner-built Zoom plugin, which lives in Anthropic's knowledge-work-plugins GitHub repository. Its path is `partner-built/zoom-plugin/skills/rest-api/troubleshooting/forum-top-questions.md`. The file describes itself as a checklist of the most common forum questions for Zoom REST API integrations. It opens with routing questions to ask first and then covers access token errors, Server-to-Server OAuth migration, webhooks, and recordings and transcripts.